Elena, a Claude Tag admin at a clinic-scheduling startup, gave a Slack channel a new bundle of access and then replied in yesterday's thread to try it. Claude ignored the new custom instructions, and she nearly redid the setup.

Her test was in the wrong place. In Claude Tag, a change to where a bundle applies takes full effect only in new threads. A thread that is already running holds on to the skills, plugins, and custom instructions it started with. Elena should start a new top-level thread in the channel and test there.

Connectors are the exception. One that was added after a thread began still works in that thread if someone asks Claude to use the service by name. A teammate who needs only the new connector can stay in the old thread and name the service.